# Which Claude Code CLI command gets you back to a session?

A Claude Code session is a saved conversation tied to a project directory. The right way to return to one depends on what you know about it and on whether you are at the shell or already inside Claude Code.

**You want whatever you were doing last in this directory.** Run `claude --continue`. It reopens the most recent session in the current directory.

**You want to browse.** Run `claude --resume` with nothing after it. The session picker opens and you choose from it.

**You can identify the session.** Give `claude --resume` an argument to name the one you want. Three kinds of argument work:

| What you have | Command |
| :- | :- |
| The session's name | `claude --resume <name>` |
| The session's ID | `claude --resume <session-id>` |
| Its `.jsonl` transcript file | `claude --resume <transcript-path>` |

The transcript path has to be absolute.

**You remember the pull request but not the session.** Run `claude --from-pr <number>`. This also opens the session picker, narrowed to the sessions linked to that pull request:

```bash
claude --from-pr 412
```

**You are already in an active session.** Quitting is unnecessary. Type `/resume` to switch to a different session from where you are.

The two easiest to confuse are `--continue` and a bare `--resume`. The first selects the session for you by recency and directory, while the second leaves the selection to you. `/resume` differs from every flag above in where you type it: it is a command inside Claude Code, and the flags go on the shell command line.